**skill-creator in chat**

In a Claude chat, `skill-creator`, Anthropic's skill for writing and testing other skills, evaluates a custom skill sequentially. It takes the test prompts one at a time and displays the results in the conversation. Chat is the more limited setting for this skill. Cowork and Claude Code give it more to do, including a baseline run without the skill, parallel execution, and pass rates, timing and token counts.